The training data cutoff of Claude Haiku 4.5 is Jul 2025, but it is not the date that describes where the model's knowledge is strongest. That role belongs to the reliable knowledge cutoff, defined as the date through which knowledge is most extensive and reliable. For Claude Haiku 4.5 the reliable knowledge cutoff is Feb 2025, which comes earlier than the training data cutoff.